A project document on claude.ai is presented to the organization's AI security server when a member saves it. It's also presented when Cowork or Claude Code wrote it, provided the tool ran on a member's computer and was signed in with the member's account. That doesn't bring those two products into scope generally: file checks, the Inference hooks beta for Claude Enterprise behind this screening, don't check Claude Code and Cowork themselves, or don't always.